**We have Ruby, Go and Python clients, all on the SDK thread helper. Do we each need our own resume-and-replay logic for paused Claude turns?**

The helper covers it. When a response on a message thread (a beta Claude API feature) stops with `stop_reason: "pause_turn"`, call the helper's send method with no messages. The method is `send()` in Python, `Send()` in Go and C#, and `send_message()` in Ruby. The helper sends a continue request with an empty `messages` list, and if that request returns a 404 error, it replays the conversation. In Python, with `thread` created by `client.beta.messages.thread(...)`:

```python
resumed = thread.send()
```

Don't pass a `user` message while the turn is paused, because the API rejects it. Requests that enable Resumable Messages (beta) follow other steps.